Impact metrics, in Anthropic's approach to showing ROI for Claude Code on Google Cloud, assess whether Claude is delivering measurable engineering outcomes. They compare throughput, cycle time and review speed against a baseline, and add qualitative measurements on specific bodies of work. Anthropic notes that the needed baseline already exists, in the form of the organization's delivery history held in source control and tickets.